# Worked example: briefing a leadership group on human-agent teams

Amara heads operations at a mid-sized company. Her leadership group has asked for a short briefing on human-agent teams, meaning teams where AI agents and people work together. She wants one framework and two accounts from companies with experience, and she finds them in Claude Academy's collection on the topic.

**The framework.** Amara opens with "Building AI-fluent organizations". Her first slide lists its three levers of organizational transformation with AI: what mindsets people hold, which AI-related skills they can apply to complex tasks, and what access they have. A colleague reviewing the draft proposes presenting access only, to save time. Amara keeps all three on the slide, because for leaders building a culture of AI fluency the levers operate as a single system.

**The first account.** For a picture of how the work itself is changing, she cites "Lessons from Anthropic on building effective human-agent teams". It traces the move from single-player to multiplayer work with AI, and its examples come from Anthropic's own teams.

**The second account.** To include a company other than Anthropic, she adds "Turning conversation into knowledge: how Slack builds human-agent teams". That piece is a conversation with Jaime DeLanghe, who is Chief Product Officer at Slack.

**The result.** The briefing has three parts: mindsets, skills and access presented as one system, Anthropic's examples of multiplayer work, and DeLanghe's conversation about how Slack builds its human-agent teams.